**Q: We ship a few kinds of software and I keep second-guessing "confidential" versus "public" for Claude login. Is there a simple rule?**

Ask whether the app has a back end, meaning a server that you run. For signing in with Claude (beta), the answer sets the client type:

| App | Client type |
|---|---|
| Has a back end | Confidential |
| Desktop, mobile, or CLI with no back end | Public |
| Runs only in a browser | Add a back end, then confidential |

The last row is the one that trips people up. The Claude Console lists browsers under **Public client**, but the token endpoint doesn't support CORS, so a browser-only app needs a back end added and should be registered as a confidential client.